The agent loop of the Claude API computer use tool repeats one cycle: Claude requests actions, the application runs them, and the results go back in the next request. Screenshots among those results stay in the conversation, and each contributes roughly 1,000–1,800 input tokens. The Claude API also limits how many images a request may hold and how large the request may be. An application that runs long desktop tasks should shorten its history ahead of those two limits, not after reaching them.